**`~/.claude/keybindings.json` and `Ctrl+J`**

`~/.claude/keybindings.json` is the Claude Code file where you unbind `Ctrl+J` so that it stops adding a new line in the prompt box of the VS Code extension. Unbinding means setting the key to `null` in the `bindings` object of the entry whose `context` is `Chat`:

```json
"ctrl+j": null
```

After saving, run **Developer: Reload Window** from the Command Palette. If the `CLAUDE_CONFIG_DIR` variable is set, `keybindings.json` is in that directory instead. This fix requires VS Code extension version 2.1.309 or later.